Microsoft Foundry's model support for async tools varies with hosting. Async tools are the Messages API feature for keeping a slow Claude tool call open with a `status: "running"` result. Microsoft Foundry (hosted on Anthropic) has the same 14 models as the Claude API. Microsoft Foundry (hosted on Azure) lists half as many, 7 in all: Claude Opus 5.5, 5 and 4.8; Claude Sonnet 5.6, 5.5 and 5; and Claude Haiku 5.5.